The support team at a tax-preparation company has spent weeks checking how Claude Fable 5.2 explains deductions to customers. Management now wants quicker replies, and the team lead worries that "quicker" means a smaller, less capable model that would need the whole review again.

Fast mode does not swap the model. With `speed: "fast"` on a Messages API request, the Claude API still runs Claude Fable 5.2; only the inference configuration, meaning the way the model is served, is different. Intelligence and capabilities stay the same, while output arrives at up to 2.5x more tokens per second than at standard speed.

What does change is cost, since fast mode carries premium pricing. The speedup applies to how quickly tokens are generated, not to the time before the first token appears.